**`content_hash` in a plugin scan snapshot**

`content_hash` is an optional string in the `scan` snapshot of a `claude_plugin_security_scan_override_updated` activity, which Anthropic's Compliance API returns from `GET /v1/compliance/activities` when an administrator allows a plugin version despite its security scan verdict or the allowance is revoked. The field holds a fingerprint of the files that were scanned. Two scans that carry the same `content_hash` examined the same content. The value is null in two situations: the scan had not completed, or it was recorded before fingerprints were kept.